**Contract-Factory SIREN plugin: five tools, correct? Names?**

Correct, there are five. The Contract-Factory — Sociétés & SIREN plugin on the Claude marketplace lists these tools:

```
check_name_availability
get_company
get_dirigeant_companies
get_etablissements
search_company
```

Two of the names keep French words: "dirigeant" is the French term the listing uses for directors, and "établissements" is its word for a company's establishments. Together the tools sit behind a plugin for looking up official French company data from the National Business Register (RNE), provided by Contract-Factory.